**Keeping PHI out of Enterprise Frontier Safeguards**

*Some of our customers' traffic includes protected health information and some doesn't. I was going to split it into two workspaces and enable EFS on only one. Is that the right layout?*

The split happens at the organization level. To keep protected health information (PHI) out of Enterprise Frontier Safeguards (EFS), use two organizations for your customers' traffic.

Your current organization continues to carry the traffic that includes PHI, and it doesn't get EFS. A second organization carries the traffic without PHI. That second organization is set to **Customer use** and is separate from your internal organization. You set up EFS and onboard customers in the second one, after accepting the terms.